Sailors ask a passage-planning assistant, built on Claude Sonnet 5.5 on the Claude API, for weather routing that takes minutes to compute. As a stopgap, the developer answers the routing call with the plain text "job started" and later pastes the route into the chat.

An ordinary `tool_result` block like that is a final result, so it ends the call. Async tools on the Messages API keep the call open, and they take two changes:

1. Answer the tool call with a `tool_result` block whose `status` is `"running"`.
2. Declare the wait tool in the request's `tools`. Claude calls it when it has nothing else to do or say until a result arrives, and the application answers it.

Once the route is ready, the application sends it in another `tool_result` block for the same call. Only select models support async tools, and Claude Sonnet 5.5 is one.